"Build the next generation of government software" is Anthropic's heading for a use case in which developers build agentic features on Claude and ship them in products that government organizations already use. The features Anthropic describes check applications against local code, draft decisions, and log every step for audit. A person reviews the output before anything goes to the applicant.